**Q: We'd like a manager to approve tool calls from a separate dashboard app, while our Python worker runs the tools. Does Claude Managed Agents allow that split?**

Yes, if the worker is built on the reference custom tool loop. That loop accepts the first processed `user.tool_confirmation` for a call as the decision, whoever sent it. Your dashboard can therefore approve, and so can an earlier run of the worker process, whose approval still stands after a restart. If the worker has its own approval prompt open when an allow is processed, the allow ends that prompt.

The same openness carries a risk. A script that can use an API key, a Claude API access token or a self-hosted worker's cloud credentials could approve its own call exactly as the dashboard does, so keep those credentials away from scripts.